**When Claude does not do what was expected**

An instruction worked in one chat and not in the next, and the cause is unclear. Describing that to Claude and requesting a step-by-step guide for making the instruction apply in future chats will probably lead to advice to add it in Settings as a standing instruction. Claude Academy's "AI Fluency for Scientists (beta)" calls this move, telling the AI the problem and asking it to help, the best first step in troubleshooting with AI.